Imagine a 500 reaching a Go handler for Claude API errors that has branches only for 404 and 429. It lands in `default`, where the program can still identify both the status and the specific request involved. After `errors.As(err, &apierr)` has filled an `*anthropic.Error` from the Go SDK, the HTTP status is `apierr.StatusCode` and the request ID is `apierr.RequestID`.

```go
default:
    return fmt.Errorf("status %v, request %v: %w",
        apierr.StatusCode, apierr.RequestID, err)
```